**Q: Checking before I install. Using the Perplexity Computer plugin in Claude draws on my Perplexity credits, right?**

Yes. The Claude marketplace listing for the Perplexity Computer plugin states it directly: "Usage is billed against your Perplexity account credits." The plugin hands off a Claude dashboard to Perplexity Computer, which rebuilds it in a new thread that you can keep working on in Perplexity. You start the handoff from Claude's Share > Export > Send to menu, but the account that the plugin's usage is billed against is your Perplexity account, in the form of its credits.